**Questions from a first week with the Claude Code VS Code extension**

**How do I find one of the extension's settings?**
Search VS Code's settings for its full name. All of these names begin with `claudeCode.`, so the setting listed as `useTerminal` is found as `claudeCode.useTerminal`.

**Can I use a terminal instead of the chat panel?**
Yes. `claudeCode.useTerminal` is `false` by default; setting it to `true` starts Claude in terminal mode.

**Why does Claude open as an editor tab when the setting says `panel`?**
In `claudeCode.preferredLocation`, `panel` stands for an editor tab, and it is the default. The other value is `sidebar`.

**Why do files open in a different editor group from my Claude tab?**
The extension locks the groups Claude starts for its tabs, which sends files opened while a Claude tab is focused to another group. `claudeCode.lockEditorGroups` controls this; it defaults to `true` and needs extension v2.1.274 or later. Switching it off leaves existing locks in place until you unlock those groups.

**Can a session from the sessions list open in the group I am using?**
With `claudeCode.openSessionsInActiveGroup` on, it does so when none of the editor groups contains Claude tabs. The setting is off by default and requires v2.1.335 or later.

**What is the graduation cap icon?**
It is the onboarding checklist. `claudeCode.hideOnboarding`, `false` by default, hides it when turned on.

**Can I change the words on the spinner?**
`claudeCode.spinnerVerbs` defines the verbs the spinner rotates through during a turn. It starts as `{"mode": "append", "verbs": []}` and shares its `mode` and `verbs` fields with the Claude Code CLI's `spinnerVerbs`.